**Newer code execution and web fetch tool versions in Java**

June 2026 brought Java support for two dated tool versions. For fetching web content, release 2.45.0 of the Anthropic Java SDK (2026-06-29) covered web fetch 20260318. For executing code, the change had landed earlier, in release 2.42.0 (2026-06-18), and the tool's identifier is `code_execution_20260120`.